An event-planning tool runs a venue-comparison agent with a spending ceiling on every job. The developer's handler treats any job that hits the ceiling as dead, discards it, and starts again from nothing when the planner approves more money.

Starting over is unnecessary on Claude Managed Agents. The ceiling is a session budget, a platform-enforced cap on one session's list cost. When the session reaches the cap, it pauses with `stop_reason: budget_reached`, and raising the budget resumes it.

The handler should recognize `budget_reached` as a pause, ask the planner whether the comparison deserves more spend, and raise the budget on approval. Budget amounts are in cents, so going from $5 to $10 means changing "500" to "1000". The pause comes at the cap or a fraction past it, so the session's cost can end slightly above the budgeted amount.